**Q: Can I accept the ZDR terms today and build the workspaces next week? I figured nothing changes until a customer is approved.**

Something does change at acceptance. On Claude Platform, accepting the Platform Zero Data Retention terms turns on zero data retention (ZDR) access to the models they cover in every workspace that doesn't have 30-day retention, and that includes the Default Workspace. End customers whom Anthropic hasn't approved would get ZDR in those workspaces. Separate your traffic first, with a ZDR workspace for approved customers and a 30-day retention workspace for the rest, and accept afterward. The one exception is a vendor that uses only a model for which Anthropic gave it a later date.